An in-house recruiter at a hardware company has a senior engineering role that has stayed open for months. He has heard that a rival lost several engineers and wonders where they ended up, and he also wants to reach graduates of a university his team hires from often.

The Crustdata plugin for Claude covers recruiting and candidate sourcing in three ways. It finds candidates by title, skills, work history, education and location, which fits the role search. It searches the alumni of a company or a school, which covers the university graduates and former staff of a given firm. It also shows who joined a company, who left and where they went, which answers his question about the rival's departures. He makes each request by asking Claude.